**Q: We just finished a WhatsApp promotion and I've got a pile of exported data plus what we spent. I'd love help making sense of it. Does Automations.app's WhatsApp plugin for Claude have anything for that?**

It does. WhatsApp Business Skills, the Automations.app plugin in the Claude marketplace, includes a skill called `whatsapp-campaign-reporting`. Automations.app's listing describes it as analyzing WhatsApp Business messaging campaigns, and it names four kinds of material that the analysis uses: exports, dashboard metrics, conversions and cost data. Your exported data and spending figures match two of those four inputs, and dashboard metrics and conversions from the promotion are the other two that the skill is described as working with.